"Good" scores on later replies can coexist with a failed conversation in a multi-turn eval of a Claude app. It happens when those replies build on a mistake the assistant made earlier: viewed alone they look acceptable, and a grader that considers one assistant turn at a time passes them. The method that produces this misleading result is per-turn grading. Grading the outcome of the conversation is the recommended default unless per-turn grading is specifically requested.